**How does Insider MCP actually run requests? Arbitrary calls, or something fixed?**

Something fixed, according to the Insider One plugin listing in the Claude marketplace. It says all Insider MCP requests are permission-based, transparent and executed through predefined APIs. In the listing's words, this design is "ensuring security, control, and scalability as capabilities expand over time." So natural-language questions about the Insider One CDP and APIs go through a set of predefined APIs under existing permissions. The benefits of security, control and scalability are the listing's own claims.